If you built a small tool or document in a Claude chat before September 16, 2026, it continues to work, and publishing and sharing it remain possible. To look at its code, copy what it contains, or download it, use the controls along the top of the artifact panel. No more artifacts of this older kind can be created. Claude refers to them as legacy artifacts.